Marta administers Claude Code for a small agency and wants failed turns routed by cause: billing trouble to finance, sign-in trouble to herself. She was about to search error messages for keywords.

The `StopFailure` hook event, which Claude Code runs when an API error ends a turn, already classifies the cause in its `error` input field, and the hook's matcher filters on that field. The value is one of `rate_limit`, `authentication_failed`, `oauth_org_not_allowed`, `account_on_hold`, `billing_error`, `invalid_request`, `model_not_found`, `server_error`, `max_output_tokens`, `cloud_credential_error`, or `unknown`.

Marta can match `billing_error` for finance and `authentication_failed` for her own alerts. Overload has no value of its own in the list: an HTTP `529` overloaded response arrives as `server_error`, so that is the value to watch if she wants to hear about those turns too.